The Verified label on a listing in Anthropic's directory of Claude plugins and connectors has no application of its own. Placement, meaning where in the directory a listing appears, has no separate application either. Anthropic decides both. The label on a connector listing is distinct from Verified status for an organization, which a developer can request through the developer portal at claude.ai/directory/manage.